**Q: When Claude fires off a bunch of tool calls in one reply, can I limit how many run in parallel? My laptop struggles.**

In Claude Code v2.1.348 or later, yes. The environment variable `CLAUDE_CODE_MAX_TOOL_USE_CONCURRENCY` sets the maximum number of tool calls from one of Claude's replies that run at the same time. Left unset, Claude Code applies no cap at all, so you have to set it yourself to get a limit.

To allow at most four simultaneous calls on every launch, add this to `~/.claude/settings.json`:

```json
{
  "env": {
    "CLAUDE_CODE_MAX_TOOL_USE_CONCURRENCY": "4"
  }
}
```

The number limits how many calls from a single reply run at once.